A firewall can keep your own compute, meaning a server, lab machine, or cluster, from connecting to Claude Science (beta). SSH is the alternative where the firewall can't be opened to the required sites. Where it can, permit outbound HTTPS to `claude.ai`, `downloads.claude.ai`, `platform.claude.com`, and `api.anthropic.com`. Package installs depend on a further set of sites beyond those four.